**Reaching Claude on web, mobile, and desktop**

An integration that must be available in Claude on web, mobile, and desktop, or that should push updates to all users from one place, is not a case for an MCP Bundle (MCPB), which runs on each user's machine in Claude Desktop. Other needs lead the same way: cloud services and public APIs on centralized infrastructure, OAuth flows whose tokens are managed on the server, and public-facing integrations that multiple organizations use. Each calls for a remote connector, hosted on the developer's servers over HTTPS.